**Reviewing a colleague's rubric for a Claude Managed Agents outcome. One bullet reads "The data looks good." Approve it?**

Send it back for a rewrite. In Claude Managed Agents (beta), the grader that checks an outcome's artifact scores each rubric criterion independently, so every line has to be judgeable by itself. A vague criterion such as "The data looks good" produces noisy evaluations.

Ask your colleague what "good" means for this file and state it as something explicit and gradeable. "The CSV contains a price column with numeric values" is the kind of line to aim for: it names the file type, the column and the condition. If "good" covers several properties, write each one as its own criterion.